**The Activity Feed and Bundle plugin updates**

Claude Tag's Activity Feed includes an event for plugin changes: when the plugins of a Claude Tag Bundle change, an event is recorded. A Bundle gives Claude tools in the Slack channels and workspaces that it's attached to, and it can load plugins that add skills, hooks, and MCP servers to Claude's sessions. Adding and removing plugins both happen through an update that replaces the Bundle's full list. The Claude Tag API that performs these updates is in beta and available only to Claude Enterprise organizations.